**`quote-build` and the cost basis**

The `quote-build` skill in Claude for Manufacturing instructs Claude: "The cost basis is shown, always." Cost basis means the breakdown of where a price comes from. The skill reasons that a quote stating only *$14,720* is useless, whereas one stating *$14,720, of which $6,100 is material at the price we paid on PO-8841 in June, plus 8% scrap* is defensible, since it names the purchase order and the scrap percentage behind the material figure.